Execute is the third of the five steps in the "Multi-Step Workflow" pattern, which the plugin-dev toolkit's mcp-integration guide (tool-usage.md in anthropics/claude-plugins-official) offers to Claude Code plugin authors. It follows Setup and Validate and precedes Verify and Report. The step is a chain of Model Context Protocol (MCP) tool calls listed in this order: the parent resource is created, then the child resources, after which the resources are linked together and metadata is added. The guide writes it as follows:

```markdown
3. **Execute**: Chain of MCP tool calls:
   - Create parent resource
   - Create child resources
   - Link resources together
   - Add metadata
```